**`/telegram:access pair <code>`**

`/telegram:access pair <code>` is the approval step in the pairing flow of the Telegram plugin from Anthropic's claude-plugins-official repository. Pairing begins on Telegram, where a person sends the bot a direct message (DM) and the bot replies with a code. The user then approves that person from Claude Code by running the command with the code filled in:

```
/telegram:access pair <code>
```